A build engineer named Tomás lowered the startup timeout on his hosts, expecting it to clear out a Claude Code session that started fine and then hung for hours. The slot stayed taken.

On a Claude Code self-hosted runner (public beta, Team and Enterprise plans), `--startup-timeout-min` only covers the period before the session's child process initializes. After initialization the runner clears that count, and `--release-idle-session-min` decides when the slot is released. That flag frees a slot after N minutes of inactivity once a turn finishes or the session waits for the user's action, and its default of `0` disables it. Some sessions don't count as idle, so a child that is alive but stuck needs a different limit. Tomás should set `--kill-session-after-min` for that case and pair it with `--release-idle-session-min`.